A Claude Code user who needs an API key for CI use of this code review plugin says "create an optibot API key for CI". One who wants to sign in says "log in to optibot". These two phrases are the setup prompts for Optibot Code Review, the plugin in the Claude marketplace that brings AI-powered code review into Claude Code.